**I just added more Phone scopes to my Zoom app. I assume it needs to be re-authorized now, right?**

Right. The Zoom Phone preflight runbook in the partner-built Zoom plugin, part of Anthropic's knowledge-work-plugins repository, says to confirm that the app is installed or re-authorized after scope changes. While you are there, go through the rest of its "Confirm App and OAuth" step. The app type should be a General OAuth app for user/admin flows. The redirect URI and the allow list must both be exact and current. The required Phone scopes need to be added to the app. The runbook's decision tree names stale authorization, along with a scope mismatch, as a likely cause when OAuth works but API calls fail with 401 or 403.